**Q: I've been telling new teammates that Claude Code starts on Sonnet if you're on Pro or Team Standard, and that only the bigger plans start on Opus. Is that still right?**

That advice is out of date. With version 2.1.280 on September 22, 2026, Claude Code switched the default model for Pro and Team Standard plans from Sonnet to Opus. The change brought those two plans in line with Max, Team Premium and Enterprise, so all five defaulted to Opus from that release. The same version also added Claude Opus 5.5 (`claude-opus-5-5`) as the default Opus model. Teammates can run `claude --version` to check whether they have 2.1.280 or a later release.